Firmware-style update cycles are the norm for a Java information screen bolted to an aquarium wall: staff refresh it perhaps once a year. Its developer notices that `Model` in the Anthropic Java SDK is not declared with the language's built-in keyword for fixed lists of values, and suspects an oversight.

It is a design choice made for forward compatibility. A Java `enum` is a closed set, fixed when the code is compiled. If the Claude API were later updated to respond with a new value, an SDK built on plain `enum` types could throw a runtime exception. The SDK therefore implements enum-like types, `Model` and `AnthropicBeta` among them, as open classes. They still offer named constants such as `Model.CLAUDE_OPUS_5`, and each also has an `of(String)` factory that accepts any string. For a rarely updated screen, that design avoids the failure that a closed type would risk.